A coffee importer collects harvest reports from growers, brokers and trade journals, and wants Claude to turn them into one buying memo. The developer assumed that step-by-step tracking only made sense for jobs that run programs.

Checklist workflows in Agent Skills (folders of instructions for Claude, led by a `SKILL.md` file) suit any complex, multistep process, with or without code. Anthropic's research synthesis example contains no scripts at all:

```
Research Progress:
- [ ] Step 1: Read all source documents
- [ ] Step 2: Identify key themes
- [ ] Step 3: Cross-reference claims
- [ ] Step 4: Create structured summary
- [ ] Step 5: Verify citations
```

With the reports in a `sources/` directory, Claude reviews each document, then looks for recurring themes and for places where sources agree or disagree. It confirms that each major claim appears in the material. The summary is organized by theme, giving the main claim, supporting evidence and any conflicting viewpoints. Last, Claude checks the citations.